**I'm new to the openshell-policy quickstart. What runs on the sandbox host, and which credentials live where?**

In the openshell-policy architecture from anthropics/claude-quickstarts, the sandbox host holds the environment key and the gateway client certificate. It runs `start.sh`, whose `ant beta:worker poll` claims work from the Claude Managed Agents API with the environment key. It also runs `../openshell/on-work.sh` with `dispatcher/hook.sh`, the OpenShell gateway, the reviewer service `agentpolicy grow`, the audit collector `agentpolicy collect-audit`, and `openshell-prover`. The operator side is separate and calls the API with its own API credential. The policy owner sits on that side too and signs `ceiling.yaml`, the file giving the most access a kind of agent may have.